A plant manager assumes his site is behind because most of its numbers arrive as nightly files on a shared drive, where a supervisor pastes them into a spreadsheet.

The data-consolidate skill in Anthropic's Claude for Manufacturing plugin gives that situation as its reason for existing. According to the skill, the majority of real manufacturing data does not arrive through a connector (a live system link); it arrives as a file. Plants already run scheduled exports out of their MES (production system), historian, inspection system and planning tool, usually into a shared drive for somebody's spreadsheet.

So the skill works with what is there. It reads that folder plus the live connectors, joins everything on the identifiers the plant already has, and hands back one dataset with every unmatched record explained.